**One team's folder inside a company-wide repository**

Ingrid leads the payments team at a retailer where dozens of teams share a single monorepo, one repository holding many projects. She wants vulnerability coverage for her own directory, and she had been planning to copy that directory into a separate repository to keep the job small.

Claude Security, in beta for Enterprise plans, handles this without a copy. For a large repository or monorepo, the recommended setup is a folder scope on the repository instead of a scan of all of it. Ingrid sets the scope to her team's folder and excludes any folders she doesn't need covered. She worried that narrowing the scan would hide the shared libraries her code calls, but Claude can still pull context from the rest of the codebase as needed.